Whether Claude Code shortens bug fixes can be tested by dividing the average resolution time (MTTR) of bugs fixed without it by that of bugs fixed with it:

```
improvementRatio = mttrWithoutClaude / mttrWithClaude
```

Resolution times come from Jira bug data. A bug counts as Claude-assisted when it appears in usage selected because `claude_code.user_prompt` contains "bug" or "fix", or because a session's issue ID matches one in the bug data. This join is sketched as pseudocode in "A quickstart to measuring the return on your Claude Code investment" by Kashyap Coimbatore Murali, in Anthropic's claude-code-monitoring-guide repository.